After fixing a typo in the description of one function that Claude can call, the developer of a calendar scheduling agent saw the whole prompt charged as fresh content, including instructions and chat history that she hadn't touched.

That result follows from how prompt caching is organized in the Claude Messages API. The cached prefix is built in the order `tools` → `system` → `messages`, and a change at one level invalidates that level and every later one. Tool definitions come first, so modifying their names, descriptions or parameters invalidates the entire cache: tools, system and messages. A change at the `system` level invalidates system and messages, and a change at the `messages` level reaches only messages. To keep cache hits during a conversation, she should leave the `tools` array as first sent, since even a small wording fix counts as a modification.